**`"ask"`: the only `evaluated_permission` value a client can confirm**

`"ask"` is one of the values (`"allow"`, `"ask"`, `"deny"`) of `evaluated_permission`, the field that records the permission check's outcome on Claude Managed Agents tool-use events. It marks the calls that accept a `user.tool_confirmation`, the event that approves or rejects a call. Confirming an event whose value is anything other than `"ask"` gets a 400. Calls that the server denied under the `auto` policy, where the server evaluates each call, fall into that group, and no client confirmation overrides them.